**Easy fix for failed trigger tests: copy the words from the failing prompts into my Agent Skill's description. Works every time, no?**

That shortcut is overfitting, so avoid it. Adding specific keywords from failed queries fits the description to those particular phrasings, and it can still fail on new ones. Work out the general category or concept that the failed queries represent, and write the description to address that.

If several iterations of small edits leave you stuck, stop making incremental tweaks and try a structurally different description. A new framing or a different sentence structure may break through where further refinement of the existing wording cannot.